`sandbox.workspace.size` and `sandbox.resources` are the `cma-sandboxes` Helm chart settings for the disk and compute of each self-hosted Claude Managed Agents sandbox on Kubernetes. The first sizes the `ReadWriteOnce` volume mounted at `/workspace`, which is 10 GiB by default. The second sets a default request of 0.5 CPU and 1 GiB of memory, with limits of 2 CPU and 4 GiB. Beyond those, every sandbox has 2 GiB of scratch space at `/tmp` and another 2 GiB at `/mnt/memory`, which holds the session's memory stores.